A Claude Code plugin with several script-based command hooks does not have to convert them all to LLM-evaluated prompt hooks together. The recommended pace is a single hook first, with thorough testing to confirm that whatever the old script caught is still caught by its replacement. Both pieces of advice come from the Migration Tips in "Migrating from Basic to Advanced Hooks", part of the hook-development skill in the plugin-dev toolkit of anthropics/claude-plugins-official.